# `client.beta.user_profiles` (Anthropic Python SDK)

`client.beta.user_profiles` is the beta resource for user profiles in the Anthropic Python SDK. Three of its methods return a `BetaUserProfile`: `create(**params)` (POST /v1/user_profiles), `retrieve(user_profile_id)` (GET /v1/user_profiles/{user_profile_id}) and `update(user_profile_id, **params)` (POST /v1/user_profiles/{user_profile_id}). The `list(**params)` method calls GET /v1/user_profiles and returns a `SyncPageCursor[BetaUserProfile]`, and `delete(user_profile_id)` calls DELETE /v1/user_profiles/{user_profile_id} and returns a `BetaDeletedUserProfile`.

```python
# client is the SDK client; params holds request parameters
client.beta.user_profiles.create(**params)
client.beta.user_profiles.retrieve(user_profile_id)
client.beta.user_profiles.update(user_profile_id, **params)
client.beta.user_profiles.list(**params)
client.beta.user_profiles.delete(user_profile_id)
```